**Why the free seats vanished before anyone logged in**

Dmitri administers Claude for a translation agency on a Team plan. He invited three freelancers a month ago. Right after he sent the invitations, his available seats dropped by three, though nobody had accepted yet. Now one freelancer, back from a long trip, says that her invitation no longer works.

Both symptoms come from how email invitations behave on Claude Team and Enterprise plans. A pending invitation, meaning one that was sent but not yet accepted, occupies an available seat immediately. The person doesn't need to accept for the seat to be taken, so Dmitri should count pending invitations when he works out how much room remains.

The invitation also expires after 21 days. Because the freelancer didn't accept within that period, Dmitri has to re-invite her before she can join the organization.